Alerts from Anthropic reach a bakery wholesale-ordering assistant, but the developer's filter drops them all. He wrote it to match event names beginning with `cmek` or `bucket`, the words his team uses.

Organization webhooks, in beta on the Claude API (beta header `webhooks-2026-10-07`), name events after the Admin API's terms. The Admin API calls a customer-managed encryption key (CMEK) an external key, and it calls a customer-owned storage bucket External Storage. The filter should match these names:

| Resource | Event types | `data.id` prefix |
| --- | --- | --- |
| Encryption key | `external_key.failed`, `external_key.recovered` | `ekey_` |
| Storage bucket | `external_storage.failed`, `external_storage.recovered` | `estrg_` |

The event type is in `data.type`; the top-level `type` is `event`. The same names go in the endpoint's `enabled_events` list when he creates or updates the endpoint.